**I heard Rakuten got far fewer errors with memory in Claude Managed Agents, but surely that came with higher cost and slower responses?**

By Rakuten's account, cost and latency both fell. Rakuten's task-based long-running agents use memory in Claude Managed Agents to learn from every session and avoid repeating past mistakes. The company said: "Our agents distill lessons from every session, delivering 97% fewer first-pass errors at 27% lower cost and 34% lower latency." It added that users spend less time nudging agents to fix mistakes the system has already learned to avoid. The learning happens within workspace-scoped, observable boundaries, which Rakuten said keeps continuous learning under its control. These figures are Rakuten's reported results for its own agents.